An admin who moves Claude for M365's Bedrock direct connection onto an organization-owned Entra app registration should match its settings to the Office apps in use. Browser versions of Excel, PowerPoint, and Word require `https://pivot.claude.ai/msal-redirect.html` added as a single-page application redirect URI. Mail and calendar permissions matter for Outlook alone. The one permission shared by all of the add-ins, whether Excel, PowerPoint, Word, or Outlook, is `User.Read`, and it must have admin consent.